Six Claude Fable and Claude Mythos models have Active status, meaning fully supported and recommended. Each has a tentative retirement date, given as "not sooner than" and applying to Anthropic-operated platforms such as the Claude API. For `claude-fable-5-2` and `claude-mythos-5-2` it is November 9, 2027. For `claude-fable-5-1` and `claude-mythos-5-1` it is September 1, 2027. For `claude-fable-5` and `claude-mythos-5` it is June 9, 2027.